**I copied the usual two-field create call (name plus `reference_id`) for a Linked billing user profile. A colleague says that isn't enough for our org. When is it not?**

Your colleague is right if Anthropic has limited your organization to billing customers. In that case a user profile, the record that stands for your customer, needs `"access_type": "passthrough"`. Without that value, you can't bill the profile through Linked billing, which is part of the Claude Platform OAuth beta.

How you set it depends on whether the profile exists. For a new profile, include `"access_type": "passthrough"` in the create request together with the name and `reference_id`. For a profile you already have, update its `access_type` instead of creating another.